The AWS Console offers workspace management for Claude Platform on AWS: a workspace can be created, updated or archived there. The same three operations exist in the Claude Console, where they are limited to users who have the Admin role. Both consoles are alternatives to the Admin API, which also performs these workspace changes.